"Yes (qualified)" appears in the zero data retention (ZDR) column of the Claude API feature eligibility table, and features with this rating can be used under a Legacy ZDR arrangement. They retain a minimal, documented set of technical data, not your prompts or Claude's outputs. Structured outputs is an example: only the JSON schema is cached, for up to 24 hours since last use.